**New to this: does my app have to call the second model itself?**

*I'm adding Claude's advisor tool and can't tell if I need one API call for Sonnet and another for Opus.*

You send one request. The advisor tool (beta) pairs an executor model, which does the task, with an advisor model, which offers guidance. When the executor asks for advice, Anthropic runs the advisor server-side as a separate inference pass, passes the advice back, and lets the executor continue. All of that happens inside the same `/v1/messages` request, with no extra round trips from your application.

Your code should still handle one exception. A turn can pause in the middle of an advisor call, and you resume a paused turn by sending a follow-up request.